**I've heard the Supersql plugin cleans up messy spreadsheets with DuckDB SQL. True? And what steps does it follow?**

True. The skill is `supersql-cleaning-files`, part of the Supersql plugin listed in the Claude marketplace, and it cleans messy CSV, Excel and Parquet files using DuckDB SQL. Its description gives the steps in this order: read the file as text, find the bad values, cast, trim, remove duplicates, and save it. Casting means converting values to the proper type. The skill is meant for when a person has a messy file of one of those kinds.